Marisol runs a small architecture practice, and her contractor built a tool that uploads floor-plan documents to the Claude API. After a project closes, she wants a particular uploaded document gone, and she asks the contractor which call does that.

The answer is the Claude API's Delete File endpoint. It removes a file when it receives an HTTP request with the `DELETE` method at the path `/v1/files/{file_id}`, where `{file_id}` stands for the ID of the file in question. The contractor writes the request line like this:

```
DELETE /v1/files/{file_id}
```

Both parts matter: the method is `DELETE`, and the path starts with `/v1/files/` and ends with the ID of the single file that should be deleted.